**Shell redirect for a Claude Code self-hosted runner's output**

The redirect `>> "$HOME/claude-runner.log" 2>&1` stops the `Resource temporarily unavailable` write error in a script that starts a Claude Code self-hosted runner or orchestrator (public beta, Team and Enterprise plans). Append it to the launch command, ahead of any `&`, using a file the script's user can create. Replace `<writable-dir>` with a writable directory.

```bash
claude self-hosted-runner --environment-secret-file /etc/claude/environment-secret --base-dir '<writable-dir>' >> "$HOME/claude-runner.log" 2>&1
```

`--log-file` alone isn't a fix, since it mirrors the log while the runner keeps writing to stdout and stderr. Keep an existing `--log-file`, because the redirect doesn't change what that file receives.